**Q: Anthropic can't reach the server that handles OAuth for our tunneled MCP server. What decides which connector procedure we follow on Claude Enterprise?**

Two things decide it: whether the authorization server has a route on the MCP tunnel, and whether split metadata is published. This applies when that server is inside your network or its source-IP allowlist blocks Anthropic.

- **No route:** set up OAuth sign-in through the tunnel in place of the standard connector steps.
- **Route, no split metadata:** set the Tunnel OAuth configuration in place of those steps.
- **Route and split metadata:** use the standard steps, after confirming that `authorization_servers` in the MCP server's `/.well-known/oauth-protected-resource` lists that route's hostname. If it's missing, edit that document first, because sign-in can otherwise fail.